A help desk team has an AWS Lambda function with a ticket-search tool called `search_tickets`, and they want their support agent to use it. When the developer writes per-tool settings, he is unsure what name the agent will see.

Claude Managed Agents on Amazon Bedrock (beta) gives agents their MCP tools through Amazon Bedrock AgentCore Gateway. Whatever sits behind the gateway, such as a Lambda function or the team's own MCP server, is called a target. The gateway names a target's tools `<target>___<tool>`, joining the two parts with three underscores.

With the function registered as a target named `tickets`, the tool's name is:

```
tickets___search_tickets
```

That full name, not the bare `search_tickets`, is what belongs in the MCP toolset's `configs` entry, because an entry applies only when it has the tool's exact name.